**Q: If I connect the Astravue App, Claude can only get at what my own Astravue account can see, correct?**

Correct, according to the Astravue App's listing in the Claude marketplace. It states that every request runs with your own Astravue permissions, "so Claude sees exactly what you see — nothing more." A project that your account cannot view is therefore not visible through the app either. The listing makes a second commitment about changes: "Write actions are explicit and scoped to the work items you name." Reading is bounded by your permissions, and writing is further confined to the specific items you identify in the conversation.